**My agent's last batch of messages included a tool result, and Claude refused the turn. I send the `thread` field myself. Can I just throw the whole batch away and move on?**

Not the whole batch. With message threads (beta `message-threads-2026-08-12` on the Claude Messages API), a reply with `stop_reason == "refusal"` means the next turn should leave out or rephrase the messages that were refused. One thing survives that cleanup: if Claude's earlier reply holds a `tool_use` that is still waiting for an answer, it still needs its `tool_result`.

So drop or reword the rest of the batch, and make sure a `tool_result` for the pending call goes out. Don't continue the refused thread either. Clear the saved response `id` and send the full conversation from your own copy.